The computer use toolset is the destination for computer use code that migrates to Claude Opus 5.6. From Claude Opus 5, 4.8, 4.7, 4.6, 4.5, 4.1, or Claude Sonnet 5, move to the toolset and update your agent loop as well. From Claude Opus 5.5 or Claude Sonnet 5.5, the step concerns Amazon Bedrock, where the toolset takes the place of the `computer_20251124` tool in your Messages API code.